Tomás writes launch copy for a travel startup. His next promotion has to reach people on their phones, in their inboxes, and inside the app, and he wants it tailored to the recipient rather than identical for everyone.

His company uses OneSignal, and the OneSignal MCP server in the Claude marketplace addresses this work. According to the listing, AI agents using the server can "help create personalized omnichannel messaging across push, email, SMS, RCS, in-app messaging, and Live Activities." Omnichannel here means spanning several channels, and the listing names six: push, email, SMS, RCS, in-app messaging, and Live Activities.

Phones, inboxes, and the app itself are all represented among those six. Tomás adds the connector through "Add to Claude" on its listing and asks an agent to help create the messaging for the channels he needs.